**What happens if the model can't take system messages mid-session?**

*Suppose I send a `system.message` to a Managed Agents session and the model doesn't handle that feature. Is the text silently dropped, so that I never find out?*

You find out, because the API rejects the event. In Claude Managed Agents (beta), when the agent's primary model does not support mid-conversation system injection, the response is a validation error named `model_does_not_support_mid_conversation_system`.

Mid-conversation system injection means appending system-level context to a session that is already under way, which is the job of `system.message`. The check looks at the primary model alone, and subagent models play no part in it.

To confirm support before you send, look up your model in the Managed Agents row of the documentation's "Availability of mid-conversation system messages" listing.